**Stopping scheduled agent runs after their creator loses Google Cloud access**

Pausing, updating and archiving are the three ways to stop scheduled agent runs that continue after their creator's Google Cloud access is gone. Revocation alone doesn't end them, because individual runs don't verify again that the creator has access; that check took place at creation. The behavior applies to scheduled deployments (beta) in Claude Managed Agents on Claude Models on Google Cloud (Anthropic managed), the Anthropic-operated Claude API reached through a Google Cloud project.